Add Federation Rule Workspace (`POST /v1/organizations/federation_rules/{federation_rule_id}/workspaces`) is idempotent. This Claude API endpoint enables a workload identity federation rule for a workspace, and the link it creates between the rule and the workspace is called an enablement. When the rule is already enabled for the workspace named in `workspace_id`, calling the endpoint again returns the existing enablement.